# How to roll out Claude Code under the unified HIPAA configuration

The unified HIPAA configuration is a Claude Enterprise organization setting for organizations that have a Business Associate Agreement (BAA) with Anthropic. Three roles share the rollout: an IT or security administrator prepares developers' computers, the Primary Owner of the Claude organization applies the configuration, and an Owner turns on cloud features.

1. **Before the configuration is applied, prepare the computers.** The first task is a backup of local work, which developers should make before the administrator deploys managed settings. Once the configuration is applied, a computer can permanently delete work that has sat idle for 30 days, or for whatever cleanup period the administrator or developer set. Code tab sessions in Claude Desktop, Cowork (local mode) tasks, and Claude Code transcripts and prompt history are all affected, and deletion can begin within minutes of the app next opening.
2. **Have the Primary Owner apply the configuration.**
3. **After it's applied, verify.** Confirm the configuration on a computer, then check which cloud features stayed on.
4. **Wait at least 1 hour, then turn on cloud features.** If the organization plans to use Claude Code cloud sessions and Remote Control, an Owner turns them on at this point.

Step 4 is a separate action because applying the configuration doesn't enable cloud sessions, cloud scheduled tasks, or Remote Control. BAA coverage for any of the three requires both the applied unified configuration and an Owner having that feature turned on.